# Comparison: when an organization turns something off in Claude Desktop

Claude Desktop v1.44121.1 (2026-09-02) changed how the app responds when a capability is turned off or unavailable for an organization. Three cases show the earlier and later behavior.

| Capability | Where | Earlier | From v1.44121.1 |
|---|---|---|---|
| Live artifact sharing | Cowork | Members saw options the organization had turned off | Those options are no longer shown |
| Web fetch | Cowork | Claude retried and reported failed fetches | Claude says web fetch isn't available |
| Code sessions | Third-party (3P) deployments | A retry prompt | A message naming the organization's choice |

**Artifacts.** Sharing came under the organization's Artifacts setting and sharing policies. One exception matters: artifacts that are already shared retain Copy link and Unshare.

**Web fetch.** The new statement appears when web fetch isn't available for the organization, and it takes the place of repeated attempts.

**Code sessions.** The controlling key is `isClaudeCodeForDesktopEnabled`, and the change was made for 3P deployments. Setting it to `false` has four visible effects:

- The app does not start Code sessions, even when asked directly.
- Preview does not scan projects for a dev server.
- The computer is not offered for Remote Control.
- A Code session that is requested anyway shows "Code sessions are turned off by your organization".

A support engineer who sees that exact sentence on a user's screen can go straight to the value of `isClaudeCodeForDesktopEnabled`.